**Turning down an action while proposing another (Claude Agent SDK)**

A user might object to Claude deleting files and prefer that they be compressed into an archive. The application conveys this by denying the tool call and writing the user's idea into the denial message, which Claude reads before choosing its next step. The TypeScript lines below, inside the `canUseTool` approval callback, catch `Bash` commands beginning with `rm `. This deny-with-guidance response is named suggest alternative.

```typescript
if (toolName === "Bash" && (input.command as string).startsWith("rm ")) {
  return {
    behavior: "deny",
    message:
      "User doesn't want to delete files. They asked if you could compress them into an archive instead."
  };
}
```